A comment deadline on a notice of proposed rulemaking (NPRM) can pass without anyone having logged a decision about whether to file. That unrecorded lapse is the risk that Anthropic's regulatory-legal plugin, part of the claude-for-legal GitHub repository, sets out to address. Whether to file stays with an attorney. Bringing open comment periods into view and keeping a record of each decision is the job of the plugin's `comments` skill, run as `/regulatory-legal:comments`.